The Azure MCP Server plugin bundles Azure's MCP tools together. MCP stands for Model Context Protocol, and the plugin's listing in the Claude marketplace on claude.com summarizes its scope as "All Azure MCP tools in a single server." By that description, one server holds the whole set of Azure MCP tools.